**An outdated memory returns with new content**

After you remove an outdated entry from a memory store, it shows up again, and its text is what an agent recently wrote. That agent was in a self-hosted Claude Managed Agents session (beta) with the store attached as `read_write`, and it had modified its local file since the previous sync. The worker then recreated the memory from that file, undoing your deletion. This is the conflict case of a memory deleted in the store and changed in the sandbox.